**`ref_3 is stale or not found`: format of the reply**

An element reference such as `ref_3` identifies an element on a page in the Claude API's browser use tool (`browser_toolset_20260801`). When a member call names a reference that is stale or unknown, your application answers with an error result whose text names the reference and tells Claude how to recover:

```json
{
  "type": "tool_result",
  "tool_use_id": "toolu_01D7FLrfh4GYq7yT1ULFeyMV",
  "toolset_name": "browser",
  "is_error": true,
  "content": "Error: ref_3 is stale or not found on the current page. Re-read the page to get fresh references."
}
```

Like any browser error result, it omits the `browser_state` block.